**Finding the authoritative Server Card field definitions**

Implementers who need the exact, authoritative definition of an MCP Server Card, the static document describing a remote Model Context Protocol (MCP) server, will not find it inline in SEP-2127, the Final proposal created on 2026-01-21. The generated `schema.json` and the discovery mechanics written in `docs/discovery.md` are both derived artifacts. The file they derive from, and the single source of truth, is the TypeScript file `schema.ts` in the GitHub repository `modelcontextprotocol/experimental-ext-server-card`, where the full specification is maintained.